**Planning the upgrade of a permit-portal robot**

What has to change when a construction firm's agent, which files building permits through a county website on screen, moves to Claude Sonnet 5.6? Its developer wrote it against an earlier computer use tool version, and the loop that carries out Claude's actions reads a single action from each reply.

Claude Sonnet 5.6 answers every earlier computer use tool version with a 400 error, so the code must adopt the `computer_toolset_20260801` toolset:

1. Put the toolset in place of the old tool.
2. Delete the beta header that belonged to the old tool.
3. Update the request and the agent loop. With the toolset, one turn can contain several actions, so a loop that reads only the first would miss the rest.

If the request also sends the `fine-grained-tool-streaming-2025-05-14` beta header, remove it, because it returns a 400 error with the toolset.